Priya runs a support agent that keeps its notes in a memory store. This week it started quoting the wrong return window, and she suspects one of the notes was edited or moved.

The Claude Compliance API activity feed records those changes. The `platform_memory_updated` activity type means that the content or the path of an agent memory document was updated. She filters for it:

```
GET /v1/compliance/activities?activity_types[]=platform_memory_updated
```

Every such record carries two required fields: `memory_id`, the document, and `memory_store_id`, the store that holds it. Two more fields, `memory_version_id` and `workspace_id`, are optional and can be null, so her script has to cope without them. The `actor` field shows who made the change. A page can hold fewer than `limit` activities while `has_more` is `true`, so she keeps paging until `has_more` is `false`.